**When the final message should be the assistant's own**

There is a case in the Claude API where a request must end on an `assistant` message rather than a user turn. A response paused with a server tool still waiting to run, and the application wants it to carry on. The paused response goes back as the last message, and nothing from the user follows. Adding a user message in that position produces the error `was found without a corresponding ... block`. The signal for this case is a previous `stop_reason` of `pause_turn`.